**Q: My MCP server got a header value of `=?base64?SGVsbG8=?=`. What am I supposed to do with that?**

Decode it, then validate it. SEP-2243, the Model Context Protocol proposal for HTTP header standardization on the Streamable HTTP transport (created 2026-02-04, now Final), mirrors fields from the JSON-RPC body into HTTP headers. Some values travel in a Base64 wrapper that opens with `=?base64?` and closes with `?=`. The SEP's conformance tests list your value as the valid case:

```
Header value:  =?base64?SGVsbG8=?=
Decoded value: "Hello"
```

The server turns the wrapped text `SGVsbG8=` into `"Hello"` and validates that decoded result. The SEP is kept as a historical record of the accepted design, and the current MCP specification holds the authoritative requirements.